Getting past the Claude API's data-retention-required error does not have to mean giving up zero data retention. The error occurs when the called model requires 30-day retention and the organization's legacy zero data retention arrangement leaves that model uncovered. One answer is to switch to a model without the requirement, and Claude Opus 5.5 is one such model. A second answer depends on whether the organization qualifies for it, and its name is Enterprise Frontier Safeguards.